Open the repository of a car-wash chain's customer-reply tool and most of the code has little to do with customers. There is a retry loop, a timeout wrapper, a parser for streamed output, and untyped dictionaries for every request to Claude.

Anthropic's official client SDKs for the Claude API already do this work. An SDK handles authentication and request formatting, and it manages the authentication, `anthropic-version` and `content-type` headers automatically. Retry logic and error handling are built in, which covers the homemade loop. Streaming support replaces the parser. Requests and responses are type-safe, and the SDK provides request timeouts and connection management.

One header stays with the developer after the move. If the tool authenticates with a Developer API key scoped to the organization, its code must pass `anthropic-workspace-id` itself.